**Q: I saw `approve($event)` in a PHP snippet for Claude Managed Agents and can't find it in the SDK. What is it, and how does the answer get back to the session?**

`approve()` is a function you write: it asks a person or applies a rule of your own. Its result goes into a tool confirmation event, sent through `events->send()` with the paused tool event's ID as `toolUseID`:

```php
use Anthropic\Beta\Sessions\Events\ManagedAgentsUserToolConfirmationEventParams;

$client->beta->sessions->events->send(
    $session->id,
    events: [
        ManagedAgentsUserToolConfirmationEventParams::with(
            result: approve($event) ? 'allow' : 'deny',
            toolUseID: $event->id,
        ),
    ],
);
```

Here `$event` is the `agent.tool_use` or `agent.mcp_tool_use` event whose `evaluatedPermission` is `'ask'`. When the run is unattended, the answer should be `deny`; never allow every paused call. This `::with()` form needs PHP SDK 1.0.0 or later.